Internal use is the only part of a customer's traffic that a platform's onboarding steps can cover with Enterprise Frontier Safeguards (EFS) when that customer serves Claude to customers of their own. If the customer is eligible and wants EFS, they have to tell the platform which requests are internal. To ask about EFS for the customer's own customers, the platform contacts its Anthropic account team.